An operations bot that answers questions about a warehouse dashboard starts failing midway through conversations on Claude Haiku 5.5. Its developer insists that the code never rewrites history. The bot does send a chart by URL that is regenerated in place, takes its tools from an MCP server as they come, and routes traffic through a company proxy.

Each of those can break preserved thinking, the Claude API check that a replayed `thinking` block still matches the system prompt, tools and earlier messages that produced it. Indirect changes count as edits just as direct ones do. If the bytes behind the URL differ, if the unpinned MCP tool list shifts, or if the proxy alters the request, something already sent has changed. His audit has to cover all three paths along with the request builder, looking for anything that makes earlier content differ between two requests of one conversation.